**Worked example: triaging four finds by the Field monitor rules in Claude Managed Agents**

Suppose the Field monitor quickstart agent is given the topic "agent memory" and no lookback window. The prompt's default of 7 days applies. Its search step names arXiv, Hacker News, lobste.rs and the high-signal blogs (OpenAI, Anthropic, DeepMind and the well-known substacks), and keeps only posts that match the topic and fall in the window. Four imaginary finds show how the written rules apply.

| Find | Verdict |
|---|---|
| A lobste.rs post on agent memory, five weeks old | Outside the 7-day window |
| An arXiv paper from Tuesday that repeats a known result on a new benchmark | Noise |
| A substack post from Thursday describing what broke after a production launch | Signal |
| A Hacker News thread from Friday reporting the same kind of breakage | On topic and in the window |

The middle two verdicts come straight from the prompt's paired examples. A paper restating a known result with a new benchmark counts as noise, and a blog post that says "we shipped this in prod and here's what broke" counts as signal.

The last two finds come from different sites but make one point, so they share a cluster: grouping is by theme, not by source. The title states the claim or shift, such as "stale memories cause production failures", in place of a label like "posts about memory".

The write-up then has three parts in order: a one-paragraph synthesis, the 2-3 strongest sources, and a "so what" line saying whether a builder should work differently today or whether the finding is lab-only.